**GitHub trigger editing for scheduled tasks in Claude Code on the web**

The GitHub trigger of a scheduled task in Claude Code on the web became simpler to edit in version 2.1.336 (December 3, 2026). Its repository menu was changed to list the task's own repositories first. That ordering replaced a second menu, which could previously appear below the repository menu.